A new hire on an analytics team proposes speeding up their agent by having a less expensive model do the answer-checking step. A veteran vaguely recalls someone trying it, but nothing was written down.

Anthropic's data team recommends keeping a short list of what didn't work, since negative results are cheap to record and stop the next person from re-running the same experiment. It reported two of its own. One was swapping the adversarial reviewer, which challenges the assumptions behind a potential answer, to a cheaper model to cut latency: that lost most of the accuracy wins for no real speedup. The other was stacking additional rounds of doc refinement past a certain point. The team hit three consecutive net-negative iterations, with the docs getting longer, not better.